`text_editor_20241022` and `text_editor_20250124`, the two earliest versions of Claude's text editor tool, offered the same capabilities for viewing, creating and editing files. The first was released on October 22, 2024 with Claude Sonnet 3.5, a model that has since been retired. The second was optimized for Claude Sonnet 3.7, and its change log entry of March 13, 2025 recorded the introduction of standalone documentation for the tool.